Customers of an online furniture shop complain that the product-question assistant takes too long to finish answering. The developer who maintains it, using the Claude API, has a folder of scattered notes and one stopwatch timing from last month. She wants a published reference on cutting the wait that she can read and send to a teammate.

Anthropic publishes a cookbook on that subject, titled "Latency optimization on the Claude API". It is available at:

https://platform.claude.com/cookbook/latency-optimization-latency-optimization

Whatever change she then tries, last month's timing cannot serve as the baseline, because latency varies with traffic load and time of day. She should time the current setup beside the changed one, on the same tasks and from the same client. She should call the change a win only once her eval, the project's quality tests, shows that answers held and the measurement shows the wait fell.